If the model is being offered browser members that your driver never implemented, check whether the driver overrides `execute(ctx, name, input)`. Normally the Anthropic TypeScript SDK sends a member you didn't override as `enabled: false`. With an `execute` override, all members of the beta toolset `browser_toolset_20260801` count as served, so every default-on member is exposed. The remedy is an explicit entry for each unsupported member in `configs`:

```ts
const options = { configs: { hover: { enabled: false }, hold_key: { enabled: false } } };
```